**Q: I put logging in a `PostToolUse` hook in the Python Agent SDK, thinking it runs after every tool call. Why are failed calls missing from my log?**

`PostToolUse` is called after a tool call succeeds. Failures have their own event, `PostToolUseFailure`, so a log of both outcomes needs a callback on each. In the Python Agent SDK (`claude-agent-sdk`), a hook is a callback tied to an event, and these four events matter around tools and permissions:

- `PreToolUse` is called before tool execution.
- `PostToolUse` is called after a tool call succeeds.
- `PostToolUseFailure` is called when a tool execution fails.
- `PermissionRequest` is called when a permission decision is needed.

All four are values of the `HookEvent` type.